Implying that approvals have all been routed when some have not is treated as a worse outcome than sending nothing. For that reason, keeping a business summary narrow never justifies deleting the record of which approvers remain unrouted. Two alternative homes are allowed when the stakeholder-facing text must stay tight: an attached note, or a footer labelled "routing status". That position, and the requirement that the escalation reconciliation exist somewhere, belong to the `stakeholder-summary` skill in the commercial-legal plugin of Anthropic's claude-for-legal repository.